Two assistant turns of thinking, five recent tool use/result pairs, and a 50,000-token threshold for clearing the older tool results: a web search assistant on `claude-opus-5-6` can request all three settings in one call. With the Anthropic Python SDK, they go in an edits list whose thinking entry must lead. The list is passed to `client.beta.messages.create` as `context_management`, along with the beta flag for Claude API context editing.

```python
edits = [
    {"type": "clear_thinking_20251015", "keep": {"type": "thinking_turns", "value": 2}},
    {
        "type": "clear_tool_uses_20250919",
        "trigger": {"type": "input_tokens", "value": 50000},
        "keep": {"type": "tool_uses", "value": 5},
    },
]

response = client.beta.messages.create(
    model="claude-opus-5-6",
    max_tokens=16000,
    messages=[{"role": "user", "content": "Summarize the latest news on fusion energy."}],
    tools=[{"type": "web_search_20250305", "name": "web_search", "max_uses": 5}],
    betas=["context-management-2025-06-27"],
    context_management={"edits": edits},
)
```